Anthropic's `ant` CLI (latest version) calls Claude on Amazon Bedrock's `bedrock-runtime` endpoint with a bearer token when two variables precede the command:

```bash
AWS_BEARER_TOKEN_BEDROCK="your-bearer-token" \
  ANTHROPIC_BEDROCK_REGION=us-west-2 \
  ant messages create \
    --model us.anthropic.claude-opus-5-6 \
    --max-tokens 1024 \
    --message '{role: user, content: "Hello!"}'
```

Leave these unset, because they take precedence over the region and can send the request elsewhere: `ANTHROPIC_API_KEY`, `ANTHROPIC_AUTH_TOKEN`, an `ant` profile, Workload Identity Federation variables and settings for other cloud platforms. Claude Opus 5.6 is a Covered Model with a data retention requirement to meet first. Models numbered 4.6 or lower need `anthropic_version` set to `bedrock-2023-05-31` in a request body on stdin.